Appending the assistant turn and re-sending the request, with no tool results added, is how a Python manual streaming loop resumes a Claude API turn that a server-side tool left unfinished at its iteration limit. The loop makes this check after reading the final message and ahead of collecting `tool_use` blocks to execute. The response marks the situation with the stop reason `pause_turn`.

```python
response = stream.get_final_message()

if response.stop_reason == "pause_turn":  # server-side tool hit its iteration limit
    messages.append({"role": "assistant", "content": response.content})
    continue  # next pass re-sends messages
```